A news publisher wants a new certificate authority (CA) for the Claude Enterprise MCP tunnel to its archive. The Owner opens the tunnel's page and sees two entries under **Certificates**, one already expired. The developer assumes the expired entry no longer matters.

It still occupies a slot. A tunnel holds at most two CAs, and an expired one counts until it is revoked. With two unrevoked entries, take the first case that matches:

1. A replacement is partway done and setup did not stop at the two-certificate limit: carry on with the old fingerprint from your records, and free nothing.
2. Two clusters or two first hosts each use one of the CAs: remove one install.
3. Anything else: revoke an unused certificate.

The publisher runs a single cluster and has no replacement under way, so the third case applies and an unused certificate gets revoked.